**Q: I filtered our Claude API telemetry destinations by one workspace and got back destinations that never mention that workspace anywhere. Bug?**

Probably not. The `workspace_ids[]` filter on List Telemetry Destinations (`GET /v1/organizations/telemetry_destinations`) returns destinations that *cover* a workspace, and a destination can do that without naming it. A destination covers a workspace in any of three cases:

1. Its `workspaces.type` is `all`.
2. Its `include` list has the workspace.
3. Its `exclude` list doesn't have the workspace.

Only the second case names the workspace explicitly. A destination set to `all`, or one with an `exclude` list that leaves your workspace off, matches as well. All three rules apply to IDs of your organization's own workspaces; any other ID matches nothing.